**Two ways in: Managed Agents and the Messages API compared for tunneled MCP servers**

A private Model Context Protocol (MCP) server behind an MCP tunnel (research preview on Claude Platform) becomes reachable once the tunnel is active. Active means two things at once: the tunnel has an active CA certificate, and the tunnel stack in your network, made of cloudflared and Anthropic's proxy, is connected. Both Claude Managed Agents and the Messages API can then use the server. claude.ai cannot, because tunnels created through the Claude Console are not available there as connectors.

| | Managed Agents (Console) | Messages API |
| --- | --- | --- |
| Starting point | New session at `platform.claude.com/sessions`, with **Create new agent** selected so the MCP server list can be edited | A request in the standard MCP connector format |
| Picking the server | Under **MCP servers**, click **MCP server**, open the dropdown and select the tunnel | Add the server's URL to the `mcp_servers` array |
| Giving the address | Fill in **Subdomain** and **Path**, and read the exact URL on the **Resolves to** line | Write the `url`, the only tunnel-specific field |

In the Console dropdown, tunnels are listed first, above the public connector catalog, provided they belong to the session's workspace and have at least one active certificate.

For the Messages API, the `anthropic-beta` header is the MCP connector's, for example `mcp-client-2025-11-20`. The value `mcp-tunnels-2026-06-22` is a separate beta that belongs to the Tunnels API.

The address has the host `<subdomain>.<your-tunnel-domain>`. Its path is whatever the upstream server expects, since the proxy forwards it untouched: `/mcp` for FastMCP's `streamable-http` transport, and possibly `/` or a custom path for other servers.